A PHP developer on an event-ticketing chatbot assembles tool results herself so she can add fields to them. Her draft pushes messages at the end of every iteration, including turns where Claude simply answers in text, and she wonders how the loop is meant to end.

In the Claude PHP SDK's beta tool runner, which loops through tool calls and replies, `pushMessages()` marks the state as mutated. Call it only on turns that produced tool results. When Claude made no tool call, leave the state untouched so the loop exits. Inside `foreach ($runner as $message)`, with `$toolResults` as the array of `tool_result` blocks built this turn, a guard does it:

```php
if ($toolResults !== []) {
    $runner->pushMessages(
        ['role' => 'assistant', 'content' => $message->content],
        ['role' => 'user', 'content' => $toolResults],
    );
}
```